"We use Claude on AWS" does not say enough to configure Claude Haiku 5.5, since three distinct platforms match that description. An engineer needs to know which one is meant before choosing a model ID. `global.anthropic.claude-haiku-5-5` belongs to Amazon Bedrock (bedrock-runtime), `anthropic.claude-haiku-5-5` belongs to Amazon Bedrock, and the unprefixed `claude-haiku-5-5` is the ID on Claude Platform on AWS.